# What happens to a JSON output schema before Claude runs

With structured outputs on the Claude API, a request's JSON output schema is compiled first, and Claude runs afterward. This walkthrough describes the cost of that step and the limits around it.

**When compilation happens.** Any edit to the schema triggers it. Rewording a single `description` string counts as an edit. An unchanged schema can also be compiled again, so a first success does not rule out later compile time. For a large schema, the step can add latency.

**Why limits exist.** Compile time grows with complexity, and the API caps complexity to protect against excessive compilation times.

**The limit you can count.** A request may include up to 256 tools marked `strict: true`, the setting that turns on strict tool use. No other explicit limit exists, although some rules and limits differ on Claude 5.5 and earlier models.

**The limits you can't count.** Internal limits apply to the size of the compiled schemas. Optional parameters, union types, nested objects, and the number of tools interact, and the compiled result can become disproportionately large. A request that meets the 256-tool limit can still go over these internal limits.

**The last backstop.** The API enforces a compilation timeout of 180 seconds. A schema that clears the explicit check and still yields a very large compiled result might run into it. The remedy is a less complex schema.

**A failure from load.** A request with a JSON output schema can receive a 529 `overloaded_error` while the API is busy compiling schemas. Claude has not run at that point. Send the request again later.